The artifact list in a Claude data export gives a link to each artifact. It can also include details such as title, description, type, dates, view counts, and how many people each artifact is shared with. The export doesn't include artifacts' text, files, saved data, comments, or earlier versions, nor files uploaded to artifacts. One caveat applies: Anthropic is removing artifacts' saved data from exports, and an export may still include it until that change reaches the account.